**Timeline: Qonto's AI agents, from project start to reported results**

This sequence follows Anthropic's customer case study on Qonto, the financial services company whose in-app agents run their most complex work on Claude.

**November 2025.** Qonto's AI Lab started the agent project.

**Six weeks later.** The first agent was released, with several thousand beta customers. Sophie Cornay, Business Unit Manager of the AI Lab, credited that speed partly to Qonto's legal, risk and security teams, which co-built the solution.

**Customer-built tools.** Beyond the agents that Qonto builds itself, its Model Context Protocol (MCP) server lets customers connect their own Qonto data directly to Claude and build their own tools. Within weeks of launch, according to Qonto, one user pulled his transactions, balances, labels and invoices into Claude, sorted the flows across eleven business categories and built live indicators for cash, burn and runway. Other customers made subscription-audit dashboards to cut what they don't use. Cornay also described a user whose meeting transcripts go directly to Claude, which creates a quote on Qonto that is sent directly to the client.

**At the time of the case study.** Qonto reported three speed gains from its agents. Bank transfers were sent 2X faster, because the customer no longer searched for a beneficiary, entered an amount or copied a reference. Client invoices took 3X less time to create. Payroll ran 5X quicker. In each of these flows the customer still approved before money moved or an invoice went out.